The `except` lists in the NetworkPolicy for Claude Code's self-hosted Agent Proxy name the address ranges that the proxy's Kubernetes pod can't reach. Fill them in for IPv4 and for IPv6. Include the cluster's pod and Service ranges, its node addresses, its API server addresses, and the cloud metadata address. Leave the metadata address unblocked only when the pod's identity uses it.

```yaml
egress:
  - to:
      - ipBlock:
          cidr: 0.0.0.0/0
          except:
            - <blocked-range>
      - ipBlock:
          cidr: ::/0
          except:
            - <blocked-ipv6-range>
```